**Q: I want to see how many artifacts people in our organization create with Claude. What does one row of the artifact data in the Analytics API actually represent?**

Each row is an `AnalyticsArtifactActivity` object, defined in the Analytics reference of the Claude platform's organization API. It holds artifact-creation activity for one bucket on a given day. A bucket is a pair of values, (`artifact_type`, `is_shared`): the type of the artifact, which is its canonical MIME type, and whether the artifact is shared or private. Shared artifacts of one type and private artifacts of that same type therefore fall into separate rows for the same day. The activity that a row records is artifact creation.